**Annotated response: the JSON record of a new Claude Managed Agents vault**

When you create a vault in Claude Managed Agents, the API answers with the entire record rather than a bare ID:

```json
{
  "type": "vault",
  "id": "vlt_01ABC...",
  "display_name": "Alice",
  "metadata": { "external_user_id": "usr_abc123" },
  "created_at": "2026-03-18T10:00:00Z",
  "updated_at": "2026-03-18T10:00:00Z",
  "archived_at": null
}
```

- **`type`** identifies the object as a vault, the container for the credentials that belong to a single end user.
- **`id`** is the value to save, because vaults are referenced by ID when a session is created.
- **`display_name`** is the label you supplied, here a person's name, matching the convention of one vault for each user.
- **`metadata`** echoes the optional tags you attached.
- **`created_at` and `updated_at`** are timestamps, identical in this freshly created example.
- **`archived_at`** is `null` for a vault that was just created.

Nothing in the record names an agent. The vault reference is supplied session by session, so a developer can let one `agent` resource represent the product and let each `session` resource represent the end user being served. Alice's session references Alice's vault, and another user's session on the same agent references a different one.

Vaults are in beta under the header `managed-agents-2026-04-01`. They are offered on three platforms, each in beta: the Claude API, Claude Platform on AWS, and Claude Models on Google Cloud (Anthropic managed). The feature does not qualify for zero data retention (ZDR), with one exception for self-hosted Managed Agents under Legacy ZDR. Sessions are stateful resources, and their transcripts remain stored until you delete them.